**Q: How do I see which credential an agent proxy rule attaches? I'm looking at the rule-created event in the Compliance API.**

Read `injected_credential_id` on the `ccr_agent_proxy_rule_created` activity that `GET /v1/compliance/activities` returns in the Claude Compliance API. An agent proxy rule decides what happens to a session's outbound requests that match it, and some rules add a managed credential to the requests they allow. This field holds that credential's ID:

```json
{
  "type": "ccr_agent_proxy_rule_created",
  "injects_credential": true,
  "injected_credential_id": "apc_01HX..."
}
```

The field is optional and nullable, and it is unset when the rule adds no credential, so your parser shouldn't require it. The boolean `injects_credential` on the same activity tells you whether a credential is added at all.